**Decision guide: is CDS MCP the right plugin for a project?**

A developer browsing the Claude marketplace can check the CDS MCP plugin against a project by answering three questions.

*Is the project built on SAP's CAP?* CAP is short for the SAP Cloud Application Programming Model. The marketplace listing describes CDS MCP as a tool for "AI-assisted development of SAP Cloud Application Programming Model (CAP) projects." A CAP application matches that description directly, and CAP is the only project type that the listing names.

*Does the work call for looking things up in CDS models or CAP documentation?* Search is the function that the listing states for the plugin, and it has two targets: CDS models and the documentation for CAP. A developer who wants to find something in a CDS model is covered by the first target. Someone who needs to consult CAP's documentation during AI-assisted work is covered by the second.

*Is an MCP server the form that is wanted?* CDS MCP supplies a Model Context Protocol (MCP) server, offered as a plugin through the Claude marketplace.

When all three answers are yes, the project fits the use that the listing describes. A developer who wants to inspect the plugin before installing it can follow the "View source" link on its page, https://claude.com/marketplace/plugins/cds-mcp, where the install count is shown as 1,296.